Looking at a failure screenshot, Test Replay data, or the runs, specs and tests of a Cypress Cloud project or organization can be done from the command line with `cy-cloud`. In the Cypress plugin from Claude's marketplace, one skill runs that CLI on the user's behalf. A mention of Cypress Cloud or of `cy-cloud` is its cue, and its name is `cypress-cloud-cli`.